**Why staging and production need separate servers**

To let Claude Code release to staging while keeping it out of production, a permission rule must be able to tell the two apart. Allow rules for MCP tools cannot see arguments; they match only a server name and a tool name, as in `mcp__deploy-staging__release`. An environment passed as an argument would be invisible to them. The fix is one MCP server per environment (`deploy-dev`, `deploy-staging`, `deploy-prod`), which turns deployment into allowlisted tools rather than a credentialed shell script.